`sandbox.filesystem.allowRead` entries, the paths that Claude Code re-opens for reading by sandboxed commands, normally merge across the settings files that the session loads. Setting `allowManagedReadPathsOnly` stops that merge. Separately, Claude Code leaves out the entries from repository settings for as long as the `permissions.blockReadsOutsideWorkingDirectories` setting covers sandboxed commands.